"Our prompts were all tuned on the 4.x generation," says the maintainer of a tabletop-game rules assistant. She wants to stay in that generation on Microsoft Foundry (hosted on Azure), with Claude reasoning through tangled rule interactions and answering simple lookups fast.

The feature she describes is adaptive thinking, where Claude determines per request whether to think and for how long. On Azure-hosted Foundry, one 4.x model is listed for it through the Messages API: Claude Opus 4.8. Claude Opus 4.7, Claude Opus 4.6, and Claude Sonnet 4.6 are not on that list, although all three are listed on Microsoft Foundry (hosted on Anthropic).

She can pick Claude Opus 4.8 and include this field in the request:

```json
{"thinking": {"type": "adaptive"}}
```

Her code must handle responses both with and without thinking blocks.